**What does the Spotify plugin for Claude actually do?**

The Spotify plugin, listed in the Claude marketplace on claude.com, brings Spotify into a Claude conversation so that a person can discover music, podcasts and audiobooks. Its listing carries the tagline "Music and podcast recommendations, just for you." According to that listing, the recommendations are personalized, described there as "uniquely you." A user asks for something to listen to, and Spotify places matching songs, artists or playlists in the conversation. Although the tagline mentions only music and podcasts, the longer description also names audiobooks. The listing page offers an "Add to Claude" link for adding the plugin.